Short on time before a meeting, a backend developer is tempted to tell her coding assistant yes to the next two approvals at once.

The support-desk runbook in the GitHub repository anthropics/single-agent-loop-kit advises against it. In that exercise Claude Code pauses for check-ins, short reports of what it found, what it recommends and why, with one question. The runbook says to answer each on its own, because approving two stops in one message means never reading the first.

If Claude Code runs past a stop, she says:

```text
stop and give me the check-in for the last step
```

Should she carry on past the first change, the fold of the `returns` subagent, she can expect one check-in per change, so four in all for this example's worklist.